**I've been reading Anthropic's cache duration numbers and see gaps of just a few percent between setups. Should I treat those as real?**

Treat them as unclear. The Claude Sonnet 5.5 prompt caching measurements on the 20-issue triage job mostly used three sessions per configuration, and the noise between sessions is substantial. One comparison exposes it. The keep-alive setup sends extra requests during pauses to refresh the 5-minute cache. With no pauses it sends nothing extra, which makes it equivalent to the plain 5-minute setting. Those two equivalent setups still differed in cost by as much as 23% within a single run. Against variation of that size, a difference of a few percent in a three-run average is not a clear effect.